**Q: What is Zoom's `webinar:master` scope for, and does it handle the basic webinar operations?**

`webinar:master` is a classic Zoom OAuth scope for sub accounts. The Zoom plugin for Claude in anthropics/knowledge-work-plugins describes it as "View and manage sub account's user webinars".

The core operations are all in its list: Create a webinar, Get a webinar, List webinars, Update a webinar, Delete a webinar and Update webinar status. Beyond those, it is associated with Get webinar's token, Create a webinar template, List webinar templates, Create webinar's invite links, Get webinar tracking sources and List past webinar instances. Registrant, panelist, poll, survey, live stream and branding APIs also appear under this scope.